A Claude Code marketplace can pass validation while a plugin it lists still has a broken skill, agent, command, or bundled MCP server file. The reason is that a marketplace run never opens those files for plugins located in other directories. Catching such errors takes one check per plugin, so call `claude plugin validate` with each plugin's directory as the path, in addition to the marketplace directory.

```bash
claude plugin validate ./my-plugin
```